The trade fair has closed, and the Claude agent behind a tile manufacturer's demo kiosk is no longer needed. The developer's cleanup script is a single line, `terraform destroy`, and it exits with an error.

That is the default behavior of the Anthropic Terraform provider (beta). Deletion protection starts out on, and destroy stops until it is switched off, so removal takes two steps. First, add this argument to both the `anthropic_beta_environment` block and the `anthropic_beta_agent` block:

```hcl
deletion_protection = false
```

Then apply that edit before destroying:

```bash
terraform apply
terraform destroy
```

The two Claude Managed Agents resources end up in different states. The environment, which is the cloud container where the kiosk agent's tools ran, is deleted. The agent itself is archived.